**Which platforms give me fewer header options for Claude's fallback credit? I'm writing a config validator and want it to flag bad combinations.**

Three platforms have the short list: Amazon Bedrock, Amazon Bedrock (bedrock-runtime) and Claude Models on Google Cloud (Google managed). For these, allow exactly two beta headers, `fallback-credit-2026-07-01` and `fallback-credit-2026-06-01`. Flag `server-side-fallback-2026-07-01` and `server-side-fallback-2026-06-01`, because neither is listed for fallback credit there.

Match on full platform names, since similar ones belong to the other group. Claude Platform on AWS and Claude Models on Google Cloud (Anthropic managed) list all four headers, as do the Claude API and Microsoft Foundry. Fallback credit itself is a beta on the Messages API that cuts the cost of resending a refused request to another Claude model.